# Claude Tag: Claude as a member of a Slack workspace

Claude Tag is Claude added to a team's Slack workspace as a member. Because of that membership, Claude takes part in a channel alongside the people who already work there.

The basic interaction has two steps. First, someone adds Claude to a channel, and that person can be you, a teammate or an admin. After that, you tag Claude in the channel, and Claude replies in the thread.

Three properties separate this exchange from a chat with Claude on your own.

**Claude has read the channel.** Before it answers, Claude has read the channel, so its reply can draw on messages that people posted earlier. A question about the channel's recent work can be short, because the background is already in the channel.

**The channel's tools are available.** Claude can use the tools that are connected to the channel where it is working.

**The exchange is shared.** Everyone in the channel can see the request and Claude's reply, and any of them can join in. A solo chat involves one person and Claude, while a Claude Tag thread is open to all the members of that channel.

Suppose a designer tags Claude in a project channel and asks what the team decided about a launch date. Claude answers in the thread from what was posted in the channel, and an engineer who reads the answer can step into the same thread with a follow-up question.